An advisor may request a review prep, say "go ahead" early on without mentioning a save, ask for risk or stress figures before hearing that they need a saved portfolio, or keep a standing instruction in their settings. None of these authorizes saving a portfolio to a portfolio analytics platform such as BlackRock Advisor Center, and Claude is instructed to put the save question to the advisor anyway. The list of what falls short of agreement appears in the `/pre-meeting` skill, part of Anthropic's Claude for Financial Advisors plugin.